**I'm leaving my company next week and most of my work sits in a private Claude project. How do I hand it over to my teammates?**

Change the project's permissions before you go. In a Claude Team or Enterprise organization, a private project becomes inaccessible to other members once you have been removed from the account.

You have two ways to pass the work on. You can adjust the permissions so that everyone in the organization can edit the project, or you can invite specific users and grant them "Can edit" permissions. After your removal, a project shared with the whole organization appears under the "Team" tab, while one shared with specific people appears under "Shared with me" for those people.